**I'd like people on claude.ai to find my plugin by browsing. Where do I list it, and would Claude Code users be left out?**

List it in Anthropic's directory, at claude.ai/directory. That is the catalog that users browse on claude.ai and in Cowork when they add plugins and connectors. Claude Code users aren't left out, because a directory listing reaches them as well: when someone installs your plugin from the directory on claude.ai, it is on their account, and Claude Code loads it as `<name>@synced`.

Authors submit from the developer portal at claude.ai/directory/manage. You need a paid claude.ai plan to do so, plus a role that can submit, such as Owner, on Team and Enterprise plans.